**Q: So I don't have fiat amounts for a bunch of my transactions. I noticed the TRES "Missing required column(s)" error never mentions `Fiat Value`. Does that mean it's optional?**

Yes, you read the error correctly. In the TRES Finance bulk transaction upload CSV, `Fiat Value` (column L) is the only optional column, and it does not appear in the "Missing required column(s)" error. The `tres-upload-tx-header-validation` skill in the TRES Finance plugin for Claude Code still says to include `Fiat Value` in the header so that the template stays aligned. Its cells may be left blank, which covers your transactions without fiat amounts. Don't confuse it with the next column, `Fiat Currency`, which is required in the header row.